`risk-assessment`, `compliance-tracking` and `resource-planning` are skills in the Operations plugin of Anthropic's anthropics/knowledge-work-plugins repository, where a skill is domain knowledge that Claude uses automatically when relevant. `risk-assessment` deals with identifying, assessing and mitigating operational risks through risk registers, impact analysis and controls. `compliance-tracking` deals with audits, certifications, regulatory deadlines and policy adherence. `resource-planning` deals with planning and optimizing resource allocation: capacity, utilization, forecasting and budget.